Picture a batch of Claude Sonnet 5.6 requests in which a few set `max_tokens` to 150,000. The API creates the batch, and each of those few requests gets an `errored` result. The highest value allowed is 128,000, so bigger jobs need to be divided among several requests. A request's parameters at the ceiling look like this:

```json
{
  "model": "claude-sonnet-5-6",
  "max_tokens": 128000,
  "messages": [{ "role": "user", "content": "..." }]
}
```

Adding the `output-300k-2026-03-24` beta header doesn't help, because extended batch output isn't available for this model.